**OS policies and the parent-settings locks**

An OS policy for Claude Code, such as an HKLM registry policy on Windows or a managed-preferences plist on macOS, replaces the `managed-settings.json` file for most keys by default. An organization that uses one should therefore put the complete snippet in the policy and in the file: the `parentSettingsBehavior: "merge"` opt-in, the five `allowManaged*Only` locks that limit settings passed by launching apps, and their allowlists. The file copy still matters, since Claude Code on Windows can use it when the registry can't be read.